**My client waits for `session.status_idle` before running tools, as it always has. With async tools on, some calls just never get run. Why?**

That idle event may never arrive. In Claude Managed Agents (beta, header `managed-agents-2026-04-01`), async tools let the agent continue with other work while a tool call is pending, and the session remains `running` for as long as that other work goes on. A client that waits for `session.status_idle` can therefore miss the call. Webhooks have the same problem: one for that call might never be sent.

Change the trigger. Hold an event stream open for the session and react to the event of the call itself, such as `agent.custom_tool_use`, as soon as it shows up on the stream.